Comparing flights and hotels can mean opening dozens of browser tabs and checking them against each other. One plugin in the Claude marketplace is aimed at that chore: eDreams. According to the plugin's own listing, found at claude.com/marketplace/plugins/edreams, travelers can use it to look up both flights and hotels and compare them in a single place, by holding a simple conversation instead of moving between tabs.